Sometimes a Java application calling the Claude API needs a value for which the Anthropic Java SDK defines no constant, such as a model missing from the `Model` class. The answer is to call `of()` on that class. Where a constant does exist, as with `Model.CLAUDE_OPUS_5_6`, code refers to it directly. Constants and `of()` are the two routes for the SDK's enum-like classes, which come without builders or `toBuilder()`.